To make its invoice summaries less varied, an accounting plug-in written in C# lowers a randomness setting before each call to Claude. It talks to Claude through the `IChatClient` interface. Its developer is upgrading the `Anthropic` package and wonders whether to carry that setting over.

In v13 of the Anthropic C# SDK, the setting does nothing on this path. The `IChatClient` adapters, obtained with `AsIChatClient()`, ignore three sampling options:

- `ChatOptions.Temperature`
- `ChatOptions.TopK`
- `ChatOptions.TopP`

Swapping one option for another does not help, since all three are ignored. The developer can delete the lines that assign them, along with the plug-in's configuration entry that fed them, so that nobody tunes a value that the v13 adapter disregards.